**A report that takes longer than a minute**

Analysts at a wind-farm operator ask Claude for turbine summaries through a Claude Enterprise MCP tunnel. Most tool calls finish in seconds, but one monthly report runs for about ninety. The developer who plans a daytime settings edit wants to know which of these calls are at risk.

Applying a change to a running tunnel stack is meant to interrupt as few calls as possible. A tunnel client, the component that takes the requests, accepts no new ones once it starts stopping, and it gives calls already open up to 60 seconds to end. The short queries fit inside that window, and the ninety-second report may not.

On a Helm install, the Helm upgrade options cover giving open calls more time. Those same options also cover an upgrade when the recorded chart digest has been lost.